`maxUses` and `cacheControl` in Java and PHP, and `MaxUses`, `Citations` and `CacheControl` in C# and Go, are SDK spellings of the web search and web fetch fields `max_uses`, `citations` and `cache_control`. A Messages API agent can set them on its web tools. Claude Managed Agents (beta) does not offer them, so an agent that depends on any of the three loses that setting when it migrates to managed infrastructure.